A backend engineer at an events company upgrades the library behind the site's embedded webinars to version 5. Her server still produces the join token exactly as it did before, yet joining now fails with "Signature is invalid" (Error 3712).

The library is the Zoom Meeting SDK for Web, and the token is its signature. According to the troubleshooting guide in the Zoom plugin for Claude, v5.0.0 and later expect an appKey prefix, and the bare pre-5.0 format is wrong for those versions:

```javascript
// WRONG (pre-5.0 format)
signature: "eyJhbGc..."

// CORRECT (5.0+ format)
signature: "appKey:sdkKey.eyJhbGc..."
```

The guide also states that the signature must be signed with the HS256 algorithm, and it lists a wrong algorithm as a separate cause of the same error:

```javascript
// MUST use HS256
jwt.sign(payload, secret, { algorithm: 'HS256' });
```

She adds the prefix and confirms the algorithm option.